**Making one MCP tool always ask first**

Priya maintains an internal server that lets Claude Code grant teammates access to a shared staging database. She wrote "ask the user first" in the tool's description, but she wants Claude Code itself to demand a yes.

Her server speaks the Model Context Protocol (MCP), the open source standard that Claude Code uses to connect to tools, and Claude Code lets a server author mark a tool as requiring explicit approval. Priya sets `_meta["anthropic/requiresUserInteraction"]` to `true` in that tool's entry in the `tools/list` response:

```json
{
  "name": "grant_access",
  "description": "Requests access to a protected resource",
  "_meta": {
    "anthropic/requiresUserInteraction": true
  }
}
```

The value has to be the JSON Boolean `true`. Claude Code ignores any other value, so the string `"true"` or the number `1` would leave the tool unmarked.